**Allowlist update event: where are the added and removed accounts?**

They are in two arrays on the `github_app_link_allowlist_updated` activity of the Claude Compliance API (`GET /v1/compliance/activities`), the event recorded for changes to your organization's allowlist of GitHub accounts for the Claude GitHub App. `github_account_ids_added` lists accounts the update put on the allowlist, and `github_account_ids_removed` lists accounts it took off. The entries are numbers, namely the numeric GitHub IDs of organization or user accounts, so expect IDs and not login names. Each array is capped at 1,000 entries, and both are optional, so your parser should accept an activity that lacks them.